**Fixing `authorization denied` from the iMessage channel server**

An iMessage channel server in Claude Code that quits right away and reports `authorization denied` has not been allowed to read the Messages database, which macOS protects. This happens when the macOS access prompt was declined or didn't appear at all. The fix is manual: add the terminal you use to the list found under **System Settings > Privacy & Security > Full Disk Access**. The iMessage channel, a research preview plugin that pushes texts into a running Claude Code session, cannot run without that Full Disk Access grant.